**Q: I just installed Claude Code and feel a bit lost. Is there anything built in to help me set it up or fix a bad install?**

Start by asking Claude Code itself, because it can explain how to use it. Questions like "how do I set up hooks?" or "what's the best way to structure my CLAUDE.md?" get you an explanation from Claude.

Two built-in commands help with setup too. Running `/init` generates a starter CLAUDE.md for your project, which is the file where you keep persistent instructions for Claude. Running `/doctor` performs a setup checkup: it diagnoses problems with your installation and configuration, and it can fix them.